Rewrite the input, rewrite the result, or refuse: those are the choices that your code has for each browser call Claude makes through the beta browser toolset. Refusing means raising `ToolError` in Anthropic's Python SDK or throwing it in the TypeScript SDK. Result changes happen after the parent method returns. Input changes happen before it's called, and they carry a caveat, since the SDK performs no further check on modified input. All three are written in the driver subclass's override of `execute`.